**Framework walkthroughs with Claude**

A framework walkthrough is a follow-up request in consulting case practice where Claude explains how to apply one analytical technique to the case at hand. For a profitability tree, the prompt could read: "Walk me through how to use a profitability tree for this case. What should I be calculating at each branch? Show me what insights I'm looking for at each level." The aim is learning to apply the technique effectively when being tested or under pressure.